**`CLIENT_ASSERTION_FILE` in a two-JWT setup**

`CLIENT_ASSERTION_FILE` is the environment variable naming the file that holds the client assertion, the JWT that a Linked billing (beta) back end sends to `auth.claude.com`. Its counterpart, `ANTHROPIC_IDENTITY_TOKEN_FILE`, names the file from which the Anthropic SDK and CLI read the federation JWT for the Claude API. If your federation rule leaves its audience blank, the two audiences usually differ, so obtain a JWT for each from your identity provider. Python code reads the assertion like this:

```python
import os
from pathlib import Path

client_assertion = Path(os.environ["CLIENT_ASSERTION_FILE"]).read_text().strip()
```